**A Note to a New Teammate on File Lifetimes in the Claude Files API**

Hi Tomás,

You asked why our Java service settles each file's lifetime so early. The reason is in how the Claude Files API treats expiry. We state it once, through `expiresInSeconds` on `FileUploadParams`, and the clock starts at the upload:

```java
FileUploadParams.builder()
    .file(Paths.get("/path/to/doc.pdf"))
    .expiresInSeconds(604800L) // 7 days
    .build();
```

Afterward the value is fixed. We cannot extend it or shorten it, so whoever requests an upload has to tell us the lifetime up front. The number is whole seconds, and it must fall between 3,600 (1 hour) and 7,776,000 (90 days).

What expiry gives us is easy to overstate. Once a file has expired, any message that references it fails. It is not a guaranteed-deletion control, though. If you ever want to lean on it for data handling, read the File expiration section at `https://platform.claude.com/docs/en/build-with-claude/files.md` first.

For files that are already uploaded, you will use three calls from the Claude Java SDK, each taking the file's ID as a string:

- `client.files().retrieveMetadata(fileId)` looks up the file's metadata.
- `client.files().download(fileId)` downloads a file.
- `client.files().delete(fileId)` removes one.

So when someone says on day two that a seven-day draft is no longer wanted, the tool is `delete`, since the expiry cannot be moved forward. We make all these calls with no beta header, which needs SDK 2.56.0 or later, so please keep the dependency at that version or above.

Marta